**Nothing may move until the release manager decides**

*Our Claude Managed Agents pipeline prepares a release, then asks a person to approve the publish step. While that person thinks, the agent must not touch anything. I assume approvals pause everything, async tools or not?*

That assumption fails once async tools are on. Async tools let the agent continue while calls are open, and a call awaiting approval counts as one open call: the approval holds that call only, not the agent. The publish step would wait for your release manager, but the agent could carry on with other work in the meantime.

When all work has to stop while a person decides, create the session without async tools. Omit `async_tools` (the default is `{"type": "disabled"}`), and the agent does nothing else until its tool calls have results.